Organizations can keep their security standards while empowering business users to build tools when every development step is visible to them, and Anthropic's customer story describes that visibility as crucial for enterprise adoption. The story adds that seeing each step gives users confidence. This step-by-step view comes from the transparency features of Spring.new, a Claude-based platform for creating custom applications through natural language prompts.